On Claude Platform on AWS, client-side fallback supports nine models, with beta status, through the Messages API. The feature is SDK middleware that resends a refused request to the next model you've listed. The nine are Claude Fable 5.2, Fable 5.1, Fable 5, Opus 5.6, Opus 5.5, Opus 5, Sonnet 5.6, Sonnet 5.5, and Haiku 5.5. Claude Mythos 5.2, Mythos 5.1, and Mythos 5, which have the feature on the Claude API, aren't listed for this platform.